The manager of an independent bookstore sees that some titles sold very differently last week than over the past four weeks, and he asks what each mismatch means. Anthropic's small-business plugin includes an inventory-planner skill that has Claude compare 7-day velocity with 28-day velocity (units sold per day over each window) and read four patterns.

When the rates are roughly equal, sales are steady, so Claude plans on the 28-day rate. A much higher 7-day rate means trending up or one bulk order, so the order detail is checked before the number is believed. A much lower 7-day rate means cooling or a mid-week stockout, so the check is whether stock was available all week. A 7-day rate of zero with a positive 28-day rate means the title stopped selling or stocked out, so stock history is checked before calling it dead.